Printing one line per stored file is a quick way to audit what an application has put into Anthropic's Files API, and the audit is free because listing isn't billed. In TypeScript (SDK 0.119.0 or later, no beta header), the lines come from iterating `client.files.list()`:

```typescript
import Anthropic from "@anthropic-ai/sdk";

const client = new Anthropic();

for await (const f of client.files.list()) {
  console.log(`${f.id}: ${f.filename} (${f.size_bytes} bytes)`);
}
```

Amazon Bedrock and Google Vertex AI don't offer the Files API, so this loop doesn't apply there.